**How does Alter Domus's document engine know what to pull out of a capital call versus a valuation?**

It relies on Blueprints. In Alter Domus's Claude-powered document processing engine, a Blueprint exists for each document type and defines what to extract and how to validate it. The engine reads incoming financial documents, including capital account statements, capital calls, distribution notices and valuations, classifies each one, and extracts the fields the business needs. Checks run while the document is being processed, and validated data then flows straight into the fund administrator's operational systems. Anthropic's case study of Alter Domus describes this design.